**Session IDs, token revocation and environment groups for admins**

An admin looking for a self-hosted session's ID, or its runner if it had one, could open that session's row in the environment's admin details from December 1, 2026. A message confirmed the result after a self-hosted runner's or session's token was revoked, and Anthropic-hosted and Self-hosted headings divided the Default environment list. Claude Code 2.1.334 made these changes to the admin settings of Claude Code on the web.